**Choosing a model for precise clicking with `computer_20251124`**

If precise clicks matter in an integration on the beta `computer_20251124` computer use tool, model choice makes a difference. For screenshots that must be shrunk heavily, the model that holds up better than Claude Opus 4.6 is Claude Sonnet 4.6, which is also the more mechanically precise clicker of those two. For roughly the same precision as Sonnet 4.6 with less shrinking, the option is Claude Opus 4.7, because it has a higher resolution limit.